**asset-comps: targets for Level 1–2 competitors**

For Level 1–2 competitors, meaning marketed and late-stage ones, the Research phase of the asset-comps skill in Anthropic's anthropics/life-sciences repository gathers efficacy with specific numbers (response rates, confidence intervals, p-values) for each pivotal trial, with the population, line of therapy and comparator. Safety must come with incidence rates, not just "common AEs" (adverse events). The phase also collects dosing and route (dose, frequency, route of administration), limitations and unmet needs, commercial context from public filings if the competitor is marketed, and head-to-head data if available.